Custom Skills are Agent Skills (folders of instructions, scripts, and resources for Claude) that you upload and manage through the Skills API. They are private to your workspace. In a Messages API request, which must also include the code execution tool, a custom Skill takes the `type` value `custom` and a generated skill ID. The Python SDK argument below shows the ID format:

```python
container={
    "skills": [{"type": "custom", "skill_id": "skill_01AbCdEfGhIjKlMnOpQrStUv"}]
}
```